Scoring outputs should use the cheapest method that fits the Claude API workload being cost-tested. Where correct answers are known, diff against those golden answers. Where a person can review the results, a short rubric works. Where a machine can verify them, use an automated check such as passing tests, valid JSON or the presence of required fields. Only when no cheaper method exists does a model-graded judge become acceptable, and its calls count as API spend to be approved.